String length constraints are among the schema values that the Claude API does not enforce in structured outputs, and some nonstandard JSON Schema keywords are unenforced as well. An application that depends on those values has to check them in its own code. The gap covers both features in the structured outputs family: JSON outputs, set with `output_config.format`, and the tool inputs produced under strict tool use, set with `strict: true` on a tool.